Anthropic's partner platforms for Claude OpenTelemetry tracing number 19. In alphabetical order they are Amazon CloudWatch Omni, Arize AI, Braintrust, Databricks, Datadog, Dynatrace, Elastic, Grafana Cloud, Honeycomb, Langfuse, LangSmith, Mixpanel, New Relic, PostHog, Pydantic Logfire, Raindrop, Sentry, Snowflake, and Splunk. Each one can receive traces, meaning full records of requests, from the Claude API and the Anthropic SDK over the OpenTelemetry Protocol (OTLP). Other platforms that accept OTLP work as well.